**`extraKnownMarketplaces` for git hosts without a `.git` suffix**

`extraKnownMarketplaces` is a Claude Code setting that can hold a git entry for a plugin marketplace. Claude Code clones such an entry whether or not its URL ends in `.git`. This makes the setting the right place for marketplaces on hosts whose clone URLs don't carry that suffix, with AWS CodeCommit as one example. For those hosts, use a git entry in `extraKnownMarketplaces` instead of running `claude plugin marketplace add`.